`{"location": "San Francisco, CA", "unit": "fahrenheit"}` and `{"location": "New York, NY"}` are two valid inputs for a Claude API `get_weather` tool that requires `location` and treats `unit` as optional. To show both to Claude as samples, put them in one array at the same level of the tool definition as `name`, `description` and `input_schema`. The key for that array is `input_examples`:

```json
"input_examples": [{"location": "San Francisco, CA", "unit": "fahrenheit"}, {"location": "New York, NY"}]
```